`hiring-review`, the offer-letter skill in Anthropic's employment-legal plugin (claude-for-legal repository), tells Claude to begin by loading this configuration file:

```
~/.claude/plugins/config/claude-for-legal/employment-legal/CLAUDE.md
```

From it Claude is to take the jurisdictional footprint, the hiring review triggers, the restrictive covenant policy and the location of the offer letter template. The skill also instructs Claude to prepend a work-product header to the review, taken from the file's `## Outputs` heading. That header differs by user role.